# Handover memo: our Python services run Claude on several clouds

You are inheriting services that reach Claude through different providers, all with the Anthropic Python SDK. Here is what to know before editing an import or an install step.

**One package, six classes.** Each provider's client comes from the top-level package with a line such as `from anthropic import AnthropicAWS`. The bracketed pip extras only add the dependencies behind a class.

**Google Cloud has two offerings.** For Claude Models on Google Cloud (Google managed), import `AnthropicVertex` and install `anthropic[vertex]`. For Claude Models on Google Cloud (Anthropic managed), import `AnthropicGoogleCloud` and install `anthropic[google_cloud]`.

**AWS involves three classes.** Claude Platform on AWS pairs `AnthropicAWS` with `anthropic[aws]`. Amazon Bedrock uses `anthropic[bedrock]` for both of its classes, so look up the endpoint first. A service on `bedrock-mantle` needs `AnthropicBedrockMantle`, and a service calling the `InvokeModel` API on `bedrock-runtime` needs `AnthropicBedrock`.

**Microsoft Foundry is the simple case.** `AnthropicFoundry` works from the base install, with no extra.

```bash
pip install "anthropic[aws]"
pip install "anthropic[bedrock]"
pip install "anthropic[google_cloud]"
pip install "anthropic[vertex]"
```

Install the line that matches the service's provider.

**Two classes are beta and take a workspace ID.** They are `AnthropicAWS` and `AnthropicGoogleCloud`. Give either one `workspace_id` in its constructor, or set its own variable in the deployment. `AnthropicAWS` reads `ANTHROPIC_AWS_WORKSPACE_ID`, and `AnthropicGoogleCloud` reads `ANTHROPIC_GOOGLE_CLOUD_WORKSPACE_ID`. When you copy a deployment file from an AWS service to a Google Cloud one, rename that variable along with the class and the extra.